**What `BetaLocalFilesystemMemoryTool` does for you**

`BetaLocalFilesystemMemoryTool` implements the Claude API memory tool on top of the local filesystem, so the files that Claude stores across conversations land on your own disk. Anthropic ships it prebuilt in the Python and TypeScript SDKs. One setup chore is handled automatically: the memory root directory gets created ahead of Claude's first call. Despite the `Beta` prefix, the memory tool it serves needs no beta header.